**What kind of results should I expect back from a budgeted, hands-off `/claude-api latency-optimize` run?**

That depends on whether your Claude API project has an eval, meaning a test of answer quality. With one, the run is a measured search cut down to fit the budget. A small budget buys directions with rough sizes, and the run says so.

Without an eval, the money goes to timing the changes most likely to matter, plus the cheapest quality check the project allows, such as old and new outputs side by side on a sample of real inputs. Every result is then labeled "quality not checked" and reported as a direction, not a win, even when the timings improved.